A payroll vendor ships its payslip-explainer assistant to one customer on Microsoft Foundry and to another on Claude Platform on AWS. Its deployment script has a helper that appends a date stamp to each Claude model name, and the developer wonders what stamp these two targets need for Claude Opus 4.5.

No stamp is needed. Both platforms identify the model by the undated ID:

```
Microsoft Foundry:       claude-opus-4-5
Claude Platform on AWS:  claude-opus-4-5
```

The helper can be skipped for these two customers, and one shared constant covers both. Claude Platform on AWS should not be mixed up with Amazon Bedrock (`bedrock-runtime`), which is a separate platform where the ID is `global.anthropic.claude-opus-4-5-20251101-v1:0`. Since Claude Opus 4.5 is deprecated and retires on January 22, 2027, the constant will need a new value before then.